**Catching broken subagent frontmatter early**

Claude Code skips a project or user subagent file when the YAML frontmatter in it can't be parsed. To spot such files ahead of a session, point `claude plugin validate` at the `agents` directory that contains them:

```bash
claude plugin validate ~/.claude/agents
```

A clean result for `~/.claude/agents` says nothing about `.claude/agents`, because only the directory on the command line is examined. A clean result also doesn't prove that every file defines a subagent: valid frontmatter with no `name` isn't reported, and Claude Code treats that kind of file as documentation.